The test-score delta in `/claude-api hillclimb` is the difference between the held-out test score of a Claude-powered app at baseline and its test score at the winning round. Both scores are reported with a confidence interval. The delta counts as within noise of zero when the two intervals overlap or when a paired test over the eval cases is not significant. In that situation the report says so plainly and recommends against merging the changes.